**Is Claude Haiku 4.5 still active?**

*`claude-haiku-4-5-20251001` shows October 15, 2026 next to it. Is that a hard shutdown date? What other Haiku is supported?*

It isn't a fixed shutdown date. `claude-haiku-4-5-20251001` is listed as Active, meaning fully supported and recommended, with no deprecation date. Its tentative retirement is "not sooner than October 15, 2026", which only sets the earliest possible day. Anthropic gives at least 60 days' notice before retiring a publicly released model.

The other active Haiku model is `claude-haiku-5-5`, whose tentative retirement is not sooner than October 7, 2027. Both dates apply to Anthropic-operated platforms such as the Claude API. Amazon Bedrock and Claude Models on Google Cloud (Google managed) are partner-operated and may show a different status or date.